**Q: Qodo left a pile of comments on my PR. I assume the Qodo Skills plugin makes me go through them one at a time and then commit everything myself?**

No on both counts. The `qodo-pr-resolver` skill in the Qodo Skills plugin pulls Qodo review comments from open pull requests (PRs) and offers two ways to fix the issues: interactively or in batch mode. Batch mode is the alternative if you would rather not step through the comments interactively. The skill also comes with automatic commits and PR summary comments, so committing the fixes and posting a summary on the pull request are handled as part of its work. You do all of this from your terminal, since the plugin connects Claude Code to the Qodo platform.